No Claude API request can switch off thinking, Claude's internal reasoning, on Claude Sonnet 5.6, Claude Opus 5.5 or Claude Opus 5.6. For Go code on the Anthropic SDK, two forms are valid and equivalent: omitting the `Thinking` field of `anthropic.MessageNewParams`, or sending the adaptive union shown here, in which Claude decides when and how much to think.

```go
adaptive := anthropic.ThinkingConfigAdaptiveParam{Display: anthropic.ThinkingConfigAdaptiveDisplaySummarized}
thinking := anthropic.ThinkingConfigParamUnion{OfAdaptive: &adaptive}
```

Two other forms produce a 400. One is the budget helper `ThinkingConfigParamOfEnabled`, and the other is the `OfDisabled` variant, which is rejected whatever the effort level.